**After I create a Workspace with the Claude API, do I only get an ID back, or more than that?**

You get the whole Workspace object. A successful (200) response from `POST /v1/organizations/workspaces` has `type: "workspace"` and these fields: `id`, `archived_at`, `compartment_id`, `created_at`, `data_residency`, `display_color`, `external_key_id`, `name`, `tags` and `user_profile_id`.

The `id` looks like `wrkspc_01AbCdEfGhJkLmNpQrStUvWx`. `created_at` is an RFC 3339 datetime string, and `archived_at` is one too, or `null` if the Workspace is not archived. `compartment_id` identifies the Workspace's encryption compartment. `display_color` is the hex color code that represents the Workspace in the Anthropic Console. `external_key_id` and `user_profile_id` can be `null`.